**Logging, opening links and updating model context from an MCP App**

An interactive UI for a Model Context Protocol server may need to write log messages, open a URL, or put structured data into the model's context. MCP Apps supports all three from the UI side. They are methods on the same object that provides `connect()`, `ontoolresult` and `callServerTool()`: the `App` class, imported in TypeScript from `@modelcontextprotocol/ext-apps`. The full API reference is at `https://apps.extensions.modelcontextprotocol.io/api/`.